Claude Sonnet 5.6 offers no way to turn thinking off. The `"between_tools"` type, which does that job on Claude Sonnet 5.5, draws a two-part 400 `invalid_request_error` from the Claude API:

```text
"thinking.type.between_tools" is not supported for this model. Use "thinking.type.adaptive" and to minimize thinking, set "output_config.effort" to "low".
```

The first sentence rejects the type, and the second is the advice given by models that always think. Leave `thinking` out of the request and lower effort.